**Q: My company signed up for Claude Enterprise a while back, and I heard every Enterprise user gets Claude Code. Is that true for us too?**

Not necessarily. That rule holds for new and self-serve Enterprise plans, which have one Enterprise seat. Older Enterprise plans split seats into two types, and only one type in each pair includes Claude Code:

- If your plan has Chat seats and Chat + Claude Code seats (usage-based billing), you need a Chat + Claude Code seat.
- If your plan has Standard seats and Premium seats (seat-based billing), you need a Premium seat.

Before you set up the command line tool, confirm which seat you hold. An Owner of your organization can purchase or reassign a qualifying seat if yours doesn't include Claude Code.